How many people should the support department have next year, and should it stay one team or split into two? Daniel, a chief of staff at a software company, has been sketching boxes on a whiteboard and keeping hiring numbers in a spreadsheet. He already added the Human Resources plugin in Claude Cowork for review season and assumed it stopped there.

The same plugin includes `/org-planning`, a skill for headcount planning, org design and team structure optimization. That fits his question better than `/performance-review`, the plugin's skill for structuring a review with a self-assessment, manager template and calibration prep. Daniel opens `/org-planning` in Claude for the staffing and structure work. If an admin manages plugins at a company, the Human Resources plugin may not be available there yet.